A release manager for a desktop app that speaks the Model Context Protocol (MCP) wants to know when to schedule regression tests for the extensions the app uses. Her workaround has been to skim repository commits every week.

SEP-3392 (created 2026-09-25) addressed this lack of predictable change points. SEP-2133 had let maintainers change an official extension whenever they chose, and it required a new identifier for every breaking change.

The protocol already offered a predictable moment, because every MCP request declares a protocol revision, and SEP-2663 already defined extension behavior per protocol revision. SEP-3392 builds on that: a Stable extension changes only when a new core protocol revision is released. She can tie tests for Stable extensions to those revisions. Experimental and Beta extensions can still change with Extension Maintainer approval only, so they need closer watching.